While debugging a first-aid training simulator, a developer wants a log line for every moment that one model handed a turn to another. The Python app calls `claude-fable-5-2` with `claude-opus-4-8` as backup.

This setup uses server-side refusal fallbacks, a beta Claude API feature (`server-side-fallback-2026-07-01`) that re-runs a policy-declined request on another model in the same call. The switch points appear in `response.content`, which holds one block of type `"fallback"` per model that ran and declined the turn. `block.from_.model` names the model that declined, and `block.to.model` names the one that continued:

```python
for block in response.content:
    if block.type == "fallback":
        print(f"{block.from_.model} declined; {block.to.model} continued")
```

The attribute is spelled `from_`, with a trailing underscore. Sticky turns, which a fallback model serves, carry no fallback block, so finding none does not prove that the primary model answered.